Some tools don't work inside Claude Code's sandbox, which isolates Bash commands from your filesystem and network. You can let such a tool run outside it, at a price: the command can then reach any file, credential, or host that you can reach. It remains subject to the regular permission flow. The setting for this is `sandbox.excludedCommands`, an array of command patterns that excludes nothing until you set it and shouldn't be treated as a security boundary.

```json
{ "sandbox": { "excludedCommands": ["docker compose *"] } }
```